**We already intercept requests in our driver for the Anthropic Python SDK's browser toolset. Do we still need network rules on the container?**

You do. Interception does not see every request, so egress rules, meaning limits on outbound traffic from the browser's container, are the backstop for `browser_toolset_20260801`. Allow only the hosts that the task needs.

Check inbound access to the DevTools port while you're there. An open DevTools port gives unauthenticated, full control of the browser, and anything that connects to it bypasses `url_policy`, `file_policy` and the `confirm` approval callback. Restrict it so that only the host running the model loop can reach it. Put these rules in place before running the driver against anything but a throwaway profile.